**Confirming that the pasted key really works**

Dana, an engineering manager, created an account for the team's Slack assistant in the issue tracker and pasted its key into the admin settings. She wants evidence that the link is live.

Claude Tag, which brings Claude into Slack channels on Team and Enterprise plans, has a check for tools connected with Claude's own account. In a new thread, Dana asks:

```text
@Claude what can you access from this channel?
```

Next she requests something small that a read-only account can do:

```text
@Claude pull the five most recent issues from our issue tracker and post them here
```

Equivalent requests are a row count from one data warehouse table, the newest open support tickets, or a file found by name in a document store. Passing takes three things: the first reply lists the connected tools, the second returns data, and the request shows in that tool's audit log under Claude's account.